**Q: What fields come back when an MCP client answers `sampling/createMessage`?**

In the Model Context Protocol (MCP) schema version 2026-07-28, the client replies with a `CreateMessageResult`. `sampling/createMessage` is the request a server sends to sample an LLM through the client, and this object is the answer.

Three fields are required:

- `model`: a string holding the name of the model that generated the message
- `role`: a `Role`
- `content`: the sampled message content

Two fields are optional:

- `stopReason`: a string explaining why sampling stopped, if known
- `_meta`: a `MetaObject`

Server code can rely on `model`, `role` and `content` being present, but it should cope with a missing `stopReason` or `_meta`. `CreateMessageResult` is deprecated as of protocol version 2026-07-28 (SEP-2577) and stays in the specification for at least twelve months.